**`SessionToolRunner` and duplicate runners on Vercel**

`SessionToolRunner` dedups tool calls, and the Vercel self-hosted sandbox quickstart (anthropics/claude-quickstarts) relies on that when no Vercel KV store is attached. In that configuration every webhook delivery creates a fresh Vercel Sandbox, so a managed-agent session may end up with a duplicate runner, the process that executes its tools. The quickstart describes such a duplicate as "wasteful, not wrong", since repeated tool calls are deduplicated.